**Q: How do the science plans change by grade in `k12-lesson-plan-creation`?**

Grade band is the primary structural branch. The science reference of Anthropic's `k12-lesson-plan-creation` skill tells Claude to determine the band from the grade level and apply the matching structure before drafting. It defines four bands:

- **K–2:** concrete phenomena, teacher-facilitated sensemaking, oral and drawn models.
- **3–5:** a transitional band where written Claim-Evidence-Reasoning (CER) begins, with mechanistic models and simple data analysis.
- **6–8:** integrated across disciplines, with quantitative reasoning and formal argumentation.
- **9–12:** mathematical modeling, extended investigations, and societal/ethical dimensions.

The skill lives in the GitHub repository anthropics/k12-teacher-skills.